The Ralph Loop plugin, listed in the Claude plugin marketplace, keeps Claude on one task by means of a stop hook. When the session is about to exit, the stop hook intercepts that exit, and the plugin automatically re-feeds the user's prompt to Claude. All file modifications and the git history are preserved between iterations, so each new pass begins with the project in the state that earlier passes left it.